Configuring an OAuth client for signing in with Claude, which is in beta, involves three settings that leave nothing to choose. `code` is the sole response type, published under `response_types_supported`. `query` is the sole response mode, published under `response_modes_supported`. `S256` is the sole code challenge method, published under `code_challenge_methods_supported`. The discovery document also declares support for the `iss` parameter in authorization responses through the value `true` in `authorization_response_iss_parameter_supported`.